**What survives when inactive chats and tasks are cleared**

Files in connected folders, the rest of `~/Claude/`, and a task's live artifacts, designs, and slide decks are examples of what remains after a Claude Desktop on third-party (3P) user clears inactive chats and tasks to free disk space. The unpinned inactive chats and tasks themselves are removed for good, along with the files, live artifacts, designs, and slide decks that automatic deletion would take with them. Scheduled task runs count, and belonging to a project in use gives no protection. This cleanup happens in the **Storage** window.